**How do I stop a long-running MCP task? I tried `notifications/cancelled` with the original request ID.**

That notification is the wrong mechanism. The Model Context Protocol (MCP) Tasks Extension, accepted as SEP-2663 (a Final, Extensions Track proposal created 2026-04-27), states that `notifications/cancelled` MUST NOT be used to cancel a task. A task is the asynchronous handle a server can return for `tools/call`, and it has a dedicated method. Send a `tasks/cancel` request with the task's `taskId` string in its params, shown here as a TypeScript type:

```typescript
interface CancelTaskRequest extends JSONRPCRequest {
  method: "tasks/cancel";
  params: {
    taskId: string;
  };
}
```

The request expresses your intent to cancel an in-progress task; the server still chooses whether to honor it. SEP-2663 records the design as accepted, so the current specification governs any later changes.